An engineer at a publishing house has a Git repository with three plugin folders in it and nothing else. He would like colleagues to find those plugins in claude.ai without passing files around.

Organization sync does this: an Owner adds the repository under **Plugins & skills** or **Plugins** in **Organization settings**, and members find the plugins under **Customize > Plugins**, or under **Plugins** where the sidebar shows that instead. The repository must first be a plugin marketplace. That means it contains a `.claude-plugin/marketplace.json` file listing the plugins and the location of each one.

He adds that file with an entry for every plugin. One entry looks like this:

```json
{
  "name": "deploy-tools",
  "source": "./plugins/deploy-tools"
}
```

Because organization sync reads the repository's default branch, the file needs to be on that branch.